Crunchbase MCP, Crunchbase's private market data listing in the Claude marketplace, is presented by the company as serving two kinds of work. For a firm's own use, Crunchbase says it helps identify high-growth companies, run diligence in seconds and act on opportunities before other firms catch on. For teams building a product, Crunchbase says it can give their customers foresight into market movements directly inside that product, "without the engineering lift."